**`skills/list` and `skills/get`**

`skills/list` and `skills/get` are the two methods that a Model Context Protocol (MCP) server MUST implement once it declares the `io.modelcontextprotocol/skills` extension. The first discovers available skills, and the second retrieves a skill entry by URI. The skill files themselves are served through `resources/read`. Clients issue `skills/list` and `skills/get` only after they have observed the server's declaration of the extension.